The product owner at a crossword app company wants prompts that contain next week's unpublished answers stopped before Claude ever processes them. A developer proposes reading the organization's activity records and reacting to matches.

Reading records cannot stop anything. The Compliance API retrieves records after the fact, so by the time an entry is available, the moment to intervene has passed.

Inference hooks are the feature that acts inline. Each governed prompt is delivered to the organization's AI security server before inference, meaning before the model runs on it. That server can deny the prompt in real time.

The developer therefore puts the answer-matching logic in the company's AI security server and connects it through inference hooks. The Compliance API stays useful for looking back at what occurred, but it is not the blocking point.